**The sandboxed frame for interactive connector apps**

A sandboxed frame is where Claude runs the app of any interactive connector, a connector that displays a connected service's app inside a conversation. The sandbox is one of the limits that Claude places on every such app. A second limit covers what the app can contact: the connector has to declare in advance which external domains its app needs. The connector's developer remains responsible for the content that the app shows.